To tell whether a passing security scan run in GitHub Actions went through without a verdict, read the `skipped` output of the Claude Security action. Its value is `true` in two cases: the run passed with no verdict, or the run received the input `report`, as a second job that only drafts and posts fixes does. Two more outputs exist. The second job consumes `report`, and the `Receipt` step consumes `receipt`. All three belong to `anthropics/claude-plugins-official/plugins/claude-security`.